**Q: I've seen people mention dangerously-skip-permissions for Claude Code. Is Bypass permissions something safer? Can I use it on my laptop to go faster?**

They're equivalent. Bypass permissions is the Claude Code permission mode that matches the `dangerously-skip-permissions` flag, and it skips all checks, so nothing stops to ask for your sign-off.

Run it only inside an isolated container or virtual machine, not directly on your everyday machine. If your goal is simply fewer interruptions, Claude Code has other modes for that. Auto is the hands-off mode, with a separate classifier model reviewing most actions before they run. Don't ask suits unattended pipelines, because it auto-denies anything that would prompt.